**Q: We just got PR Steward working on one repo. Should I switch it to fully automatic right away?**

Not yet. PR Steward, which pushes commits to pull requests to address review feedback, failing checks and merge conflicts, is best started with the repository set to **Manual (@claude steward)**. In that mode a person with write access asks for it. Watch its work, and set the repository to **On** when its fixes match what your reviewers would do.

For every repository you add afterward, follow the same order:

1. Require reviews there with GitHub branch rules.
2. Add the repository on the **Claude Ship** page in your organization settings.
3. Turn on PR Steward for that repository.
4. Test PR Steward on a pull request.